**Anthropic's eligibility list: matching on your own systems**

Anthropic's eligibility list is one means of checking your customers ("end customers") against Anthropic's criteria for zero data retention (ZDR) on certain models. Your company does the matching itself, on its own systems. Preparation means assembling a list of your end customers that gives two details per company: its legal name and its primary domain. A Claude Platform company receives Anthropic's list only after accepting the **Platform Zero Data Retention terms**.